The Claude Academy course "Claude with Amazon Bedrock" contains 8 quizzes. Seven of them each belong to one topic: working with the API, prompt evaluations, prompt engineering, tool use, Retrieval Augmented Generation, features of Claude and Model Context Protocol. The eighth is the final assessment quiz. The last item in the course outline, placed after that final quiz, is a completion badge.